When speed matters in a Claude API application, one feature to evaluate is fast mode. Adoption starts with a series of checks: whether the model is supported, whether that model requires a beta header, and whether the platform and access conditions are met. Next come its pricing, its rate limits, its interaction with caching and the things it is incompatible with. A documented fallback pattern rounds out an implementation.